An IT administrator has built an internal assistant with the Python Claude Agent SDK, following the Claude Cookbook's chief of staff example. It reads files and runs scripts well, but much of the data it needs lives in outside services. Each morning he exports that data by hand and drops the files into the working directory.

Model Context Protocol (MCP) servers fit this gap. They connect agents built with the SDK to external services, custom integrations and external data sources, extending an agent's capabilities beyond built-in tools such as Bash, Read, Write and Glob. The features in the chief of staff example (`CLAUDE.md` memory, hooks, output styles, plan mode, slash commands and subagents) shape how the agent works, while MCP servers widen what it can reach. The chief of staff example does not set up MCP. The next Cookbook notebook, on the observability agent, covers connecting these servers.